Claude usage from 2025, or from over 456 days ago, is out of reach for the beta Usage and Cost Analytics API. Such history has to come from the Admin API's legacy reports, which impose no earliest date. Claude Platform on AWS offers neither of them, and Claude Models on Google Cloud (Anthropic managed) lacks the cost report. A Console organization can call both `GET /v1/organizations/usage_report/messages` for usage and `GET /v1/organizations/cost_report` for cost.